Claude Code offers two commands for recovering when Inference hooks, the Claude Enterprise check that sends prompts to an organization's AI security server, deny a request. With `/rewind`, the user selects the prompt that first brought the denied content in, selects **Restore conversation** if asked, and then edits or clears the prompt that returns to the input field. With `/clear`, the user starts over.